**My `@Claude` mention posted fine in our Slack channel, but Claude stays silent. I assume our Slack admin has to reinstall the app?**

Reinstalling isn't the fix for this symptom. When an `@Claude` mention sends but no reply arrives, Claude Tag (Claude in Slack) needs to be enabled for that channel, and that is a job for your Claude organization admin. Ask them to enable Claude Tag for the channel, and send them the setup guide. Your Slack admin is the right person in another case: when typing `@Claude` doesn't show **Claude** with an **APP** badge at all, which means the Claude app isn't installed in the workspace.